**Keeping the desk's knowledge current each week**

Notes about companies fall behind when new SEC filings appear. To catch up, a scheduled run looks through the watchlist for filings more recent than the existing notes, updates the shared memory store with whatever is new, and saves a memo under `/memos/`. The result is readable in the **Memory** tab of the web console, and **History** in that tab shows all notes from all analysts over all runs. This job is the weekly memo deployment of the Research Desk workshop, Anthropic's Claude Managed Agents sample in anthropics/cwc-workshops.